**Marked-Up Drafts from Public-Sector and Academic Applicants**

Each draft plan below concerns an application to Anthropic, made from a software vendor's link to the Verification Portal, for zero data retention or Enterprise Frontier Safeguards (beta). Reviewer comments follow.

*Draft: "A professor will apply from her individual account and personal email."*
Comment: Individual accounts cannot apply. The applicant needs a work email on the institution's domain and the Organization Admin role in its Claude API organization, plus that role in every organization already linked to it in the portal.

*Draft: "We are a private university, so we will leave out the finance figure."*
Comment: A private university may skip only the registration number, and it adds an accreditation ID. Skipping the finance figure and majority owner as well is open to public universities, which supply both an accreditation ID and a government web page naming them.

*Draft: "Our lab is government-controlled, so registration details are unnecessary."*
Comment: Supply them. A public body can omit registration details, the finance figure and the majority owner while providing a government web page that names it. Separate legal entities and government-owned or controlled labs, enterprises and funds still give their registration details.

*Draft: "The portal asked our agency for a business check; we will start it today."*
Comment: Wait. A government agency should first ask its Anthropic account team or contact support.

*Draft: "We expect an answer within days."*
Comment: The process is for established organizations that Anthropic can verify from public records, and its review can take several weeks.